Scanning a one-page letter takes a library's text-recognition tool two seconds, while a bound volume takes ten minutes. The developer of the library's Claude API assistant considers splitting it into a "fast" tool and a "slow" tool so that only one runs in the background.

One tool is enough. With async tools, a tool's definition carries no marker for async behavior. The application decides call by call, by choosing whether the first `tool_result` is a running result (`"status": "running"`). Only calls to custom tools can be handled this way, on a model that supports async tools.

Three policies are possible examples. The library could send a running result for every call of the slow tool. It could give the scan a few seconds and send one only if it's unfinished, which suits this mix of letters and volumes. Or it could define an input such as `run_in_background` and let Claude choose.